**Logging a failed database connection over MCP**

Suppose a Model Context Protocol (MCP) server cannot connect to a database at `localhost` on port `5432` and reports this to the client as a log entry. It marks the severity as `"error"`, names the issuing logger `"database"`, and puts the error text and connection details in an object under `data`. The JSON-RPC method that wraps all of this is `notifications/message`, which protocol version 2026-07-28 deprecates.

```json
{ "jsonrpc": "2.0", "method": "notifications/message", "params": { "level": "error", "logger": "database", "data": { "error": "Connection failed", "details": { "host": "localhost", "port": 5432 } } } }
```